A remote session listed by the Compliance API never shows both a user and an automated agent as its owner: of the fields `user` and `agent_id`, at most one has a value, and user-owned sessions leave `agent_id` null. Other fields place the session: its organization in `organization_uuid`, its bound project in `claude_project_id` (null when unbound), its RFC 3339 UTC creation time in `created_at` and its identifier in `id`. These objects make up the `data` array of `GET /v1/compliance/apps/sessions/remote`.